**We tightened our Claude Tag environment's network access and added block entries, but Claude still returns web search results. Misconfigured?**

Your setup may be fine. Web search runs on Anthropic's servers, so in an Anthropic-hosted environment no network setting controls it. A Bundle's domain entries apply only to requests that travel through Agent Proxy, and they neither allow nor block a search. The environment's network access setting has no say over it either.

Don't confuse search with Claude's fetch tool. Pages opened with the fetch tool are also outside domain entries, but the environment's network access setting does control them. The Claude Tag API for domain entries is a beta that only Claude Enterprise organizations can use.